**Could you give me the whole upgrade as an ordered checklist? Customer is on `org:billing_attribution`, and I'm guessing they need a fresh profile.**

They keep their existing user profile. For Linked billing, the beta Claude Platform OAuth feature that bills Claude usage to a customer's own Claude organization, moving someone from the deprecated scope to their own tokens takes three steps, in this order:

1. On the OAuth app's **Permissions** tab in the Claude Console, turn on `billing:attribution` under **Billing** and turn on **Offline access**.
2. Confirm that the app has a default workspace, where requests with a customer's own access token run.
3. Have the customer approve again, asking for `billing:attribution offline_access`.

Approving again means the same approval as when they first linked. Use the existing user profile, and don't unlink the customer first.